Path B of the Common Room plugin's roi-attribution skill, the outcome-first spot check of named opportunities, includes a guard against duplicate names. Names such as "Renewal" and "Expansion" repeat across CRM records, so Claude first counts how many opportunities carry the requested name. If more than one matches, it either adds the Account group, using that account's domain, to the filter or asks the user which opportunity is meant.